**Plan Mode's benefit after execution in Claude Code**

Plan Mode, where Claude Code explores and drafts a plan without editing files, keeps paying off after the plan is approved and executed. Claude does its best to troubleshoot before it considers the plan finished, but at times the user needs to step in. Having worked in Plan Mode, the user also has the context of how the results were reached, which helps guide Claude's next decisions.